In the Anthropic Python SDK, the `client.messages.stream()` context manager takes `tools` and `tool_choice` next to the usual `model`, `max_tokens` and `messages`. The weather request below runs on `claude-opus-5` with a limit of 1024 tokens and prints text from `stream.text_stream` as it arrives.

```python
tools = [{
    "name": "get_weather",
    "description": "Get the current weather in a given location",
    "input_schema": {
        "type": "object",
        "properties": {"location": {"type": "string", "description": "The city and state, e.g. San Francisco, CA"}},
        "required": ["location"],
    },
}]

with client.messages.stream(
    model="claude-opus-5",
    max_tokens=1024,
    tools=tools,
    tool_choice={"type": "any"},
    messages=[{"role": "user", "content": "What is the weather like in San Francisco?"}],
) as stream:
    for text in stream.text_stream:
        print(text, end="", flush=True)
```

Its `tool_choice` value is `{"type": "any"}`.